Kofi's plan for a newsletter-drafting tool seemed tidy: skip the database column, and before each Claude call ask Anthropic to register the publisher under the same internal ID, trusting it to hand back the existing record.

It won't. The record is a Claude Platform user profile, and `POST /v1/user_profiles` isn't idempotent. Every call creates a new profile, even when `reference_id` (Kofi's own ID for the end customer) matches an existing one. Running this Python SDK code twice yields two profiles:

```python
client = anthropic.Anthropic()

profile = client.user_profiles.create(
    external_user_details={"reference_id": "pub-3051"},
)

print(profile.id)
```

Kofi should create one profile per publisher before the first request sent with its ID. Onboarding is a common place to do it. He stores the returned `uprof_` ID on the publisher's record, and every later request reuses it from there.